An operations coordinator at a landscaping company, Priya, set up several automatic tasks last spring. Now one needs to stop for the winter, another needs a change, and she has lost track of which apps are hooked up.

The Zapier connector for Claude handles this upkeep from the chat. Priya can list, check, pause, edit, or delete her automations by asking Claude, so she can pause the seasonal one and edit the other without removing either. For the apps themselves, the connector lets her see connected apps, sign in to new ones, and choose which actions are enabled. If she finds herself making the same request again and again, she can save the repeated task as a Zapier skill.